# Code review: a setup change for the self-hosted Agent Proxy VM

This change prepares a Debian VM for Claude Code's self-hosted Agent Proxy (public beta), which self-hosted runners use for their outbound traffic. The author creates the VM with the cloud's defaults and then runs these commands from a personal login:

```bash
sudo useradd --system --user-group --create-home --home-dir /var/lib/agent-proxy --shell /usr/sbin/nologin agent-proxy
sudo -u agent-proxy -H bash -c 'curl -fsSL https://claude.ai/install.sh | bash'
```

**Account creation is right.** The `useradd` line makes a non-root `agent-proxy` account with its own group and no login shell. Keep that primary group to this one account, and give the account neither `sudo` nor a group that gives root.

**The home folder isn't closed.** It must have mode 700. Add this after the first line:

```bash
sudo chmod 700 /var/lib/agent-proxy
```

**The `use_pty` check is missing.** The install line is a `sudo -u agent-proxy` command. Before running any such command, confirm that `sudo -l` on the VM lists `use_pty`. If it doesn't, add `Defaults use_pty` with `visudo`.

**The VM carries the cloud's default account.** Change this. The proxy's VM should have no cloud identity, or a dedicated one that holds only what the proxy needs.

**No inbound rules are defined.** This cloud has security groups, so the proxy's inbound rules belong there, as they would in a cloud network firewall. The listener, the port that runners connect to, should accept connections only from the runners' network or a TLS terminator in front of it. Please also confirm that no broad internal rule opens the listener.